**Q: I figured a newer Claude model would be smart enough to ignore the outdated scaffolding in my prompt. Can't I leave it in while I compare models?**

That expectation runs backwards. Newer Claude models follow legacy prompt scaffolding, meaning instructions and structure written for an older model, more literally than the older model did. If you judge a model swap on the Claude API under a dated prompt, the comparison can put the models in the wrong order, and the swap can even add cost instead of removing it. Audit the prompt first, then run the model comparison against the cleaned version so the ranking isn't distorted by stale instructions.